**Q: My colleague and I both mentioned Claude in Slack and both got "This workspace isn't set up for Claude Tag yet." Hers had a link to set it up and mine didn't. Is something wrong with my account?**

No, Claude Tag words that reply according to who sent the message. The version with the link reads "A workspace admin can run `@Claude connect`, or set it up here." Someone who isn't a Slack workspace admin is instead told to ask a Slack workspace admin to run `@Claude connect`, and the settings link is left out. Both versions report the same condition: the workspace hasn't been paired with a Claude organization on a Team or Enterprise plan. Ask a workspace admin to run the command.